**Where to find a recipe for testing a prompt template with generated inputs**

A developer who has written a prompt template for Claude and wants to evaluate and improve it needs test cases to run through it. Claude itself can write those test cases, called through the Claude API. Anthropic's worked Python example of this approach is in the Claude Cookbook under the title "Generate synthetic test data for your prompt template," which was published on August 16, 2024.